On claude.ai and in the Claude apps, Claude Sonnet 5 uses a system prompt that is publicly readable. A developer curious about the prompt that is in place for Claude Sonnet 5 on those surfaces can look it up in the Claude Platform docs. It is published as the Claude Sonnet 5 system prompt at https://platform.claude.com/docs/en/release-notes/system-prompts/claude-sonnet-5.